**Should I always pass `version` when updating an agent in Claude Managed Agents? I have an interactive editing tool and also a CI job that pushes agent definitions from our repo.**

Treat those two callers differently. In Claude Managed Agents (beta), `version` is optional on an update. With it, the update succeeds only while the agent is still at that version, and otherwise returns a 409. Without it, the update goes through unconditionally.

For your editing tool, send `version`, which is the recommended default for interactive callers. For the CI job, omitting it is a good fit. A job that syncs checked-in agent definitions is a declarative apply loop, and skipping `version` suits such a loop when the loop owns the agent.